Vaults give Claude Managed Agents (beta) a register-once model for third-party secrets. The developer stores a credential for an outside service a single time and afterward points to it by ID whenever a session is created. Three things follow from this design. No secret store has to be operated by the developer, tokens do not need to travel with every call, and it remains clear which end user an agent was acting on behalf of.